Halfway through a provisioning script, a site reliability engineer's request to store a service login in Claude Tag timed out. She cannot tell whether the login was saved, and she hesitates to run the step again.

She can send it again. The request was Create Bundle Credential, which adds a credential to a Claude Tag Bundle, the holder of credentials that sessions use:

```
POST /v1/organizations/claude_tag/bundles/{bundle_id}/credentials
```

This request can be repeated after a timeout or a 5xx error. If the credential was stored, the repeated request returns 409. That status answers her question, since it tells her the earlier attempt went through even though she never saw its response. In her script, she retries the create after a timeout or a 5xx and treats a 409 on that retry as a sign that the credential is already stored.